A former operations manager has an idea for a software product but has never worked as a programmer, and she wonders whether she stands any chance against larger incumbents. Anthropic addressed that question in its November 17, 2025 article "How three YC startups built their companies with Claude Code." It argued that agentic coding tools like Claude Code were fundamentally changing how startups from the accelerator Y Combinator build and scale. The article made three specific claims: founders can ship products directly from the terminal, development cycles compress from weeks to hours, and even non-technical founders can compete with established players from day one. These are Anthropic's claims, which it illustrated through interviews with three startups: HumanLayer, Ambral and Vulcan Technologies.